**Why one `POST` fails while unlisted hosts work**

At a bike-sharing company, Claude can post to several services that nobody ever configured, yet a `POST` to the dock telemetry host is refused. That host is the only one the developer explicitly permitted.

Claude Tag's fallback rule explains it. When no domain entry (an allow or block rule in a Claude Tag Bundle) or credential matches a request, Agent Proxy, Claude Tag's network layer, follows the network access setting of the channel's environment, the sandbox that Claude works in. Here that setting lets the unconfigured services through. The exception arises when an entry names the host and allows only some methods, which is the default, or only some paths. Agent Proxy then refuses unmatched requests to that host. Listing `POST` in the entry's match fields fixes it. The Claude Tag API is a beta for Claude Enterprise organizations only.